**Q: I'm new to the QuickNode plugin for Claude, and a colleague told me it can add and remove security rules on endpoints, not only show them. Is that right?**

Your colleague is right. The QuickNode connector, which brings blockchain infrastructure management into Claude, includes `create-security-rule` for adding a rule and `delete-security-rule` for removing one. Two more tools round out its endpoint security group: `list-endpoint-security`, which lists an endpoint's security, and `update-endpoint-security-options`, which updates its security options. That makes four security tools in total, and three of them make changes. They match the claim in QuickNode's Claude marketplace listing that users can configure security controls from natural language.